**`CLIENT_PORT` and `ALLOWED_ORIGINS` for a remapped MCP Inspector port**

`CLIENT_PORT` and `ALLOWED_ORIGINS` are the two ways to run the MCP Inspector's Docker container on a different host port. With only `-p 127.0.0.1:8080:6274`, the browser's origin is `http://localhost:8080`, which does not match the in-container port, and connects return `403`. Either move the in-container port to match, or allow the new origins:

```bash
docker run --rm -e CLIENT_PORT=8080 -p 127.0.0.1:8080:8080 \
  ghcr.io/modelcontextprotocol/inspector

docker run --rm -p 127.0.0.1:8080:6274 \
  -e ALLOWED_ORIGINS=http://localhost:8080,http://127.0.0.1:8080 \
  ghcr.io/modelcontextprotocol/inspector
```

Keep the `127.0.0.1:` prefix on the published port in both cases.